**Q: Cleaning up old service accounts in our Claude Console org. Will archiving one break anything that holds its key?**

Yes. A service account key stops working as soon as its service account is archived, so find out what still uses the key before you archive the account.

The Claude Console introduced service account keys on August 27, 2026. Such a key acts as the service account it belongs to and carries that account's permissions. The key therefore depends on the account in two ways: the account determines what the key is allowed to do, and archiving the account ends the key. Move any job that must keep running onto a key for an account you are keeping, then archive.